**Q: What's the "For the advisor" part of an /alts-brief brief?**

It is a short section naming every question the brief was written around rather than waiting on. The /alts-brief skill in Anthropic's Claude for Financial Advisors plugin wants each item phrased as a question the advisor can answer in a word, not as a noted default. The skill's own example contrasts the two. "I'll use trailing 12 months unless you say otherwise" states a choice, while "Is trailing 12 months the right window, or is there a prior brief to measure from?" asks one.

These questions are asked in the file and then again in the chat. Asking them in chat never replaces putting them in the file.